**We can't read the Sealed Safety Data anyway. Can we skip that bucket?**

*It seems pointless to provision storage my team can't open. We only want the readable case files from Enterprise Frontier Safeguards.*

Skipping it means no Safety Case files. In Enterprise Frontier Safeguards (beta), those files are delivered only for a workspace that has a safety data bucket. You're right that your team can't read the Sealed Safety Data it holds, but it's still a condition of delivery.

Select it under **Sealed Safety Data storage**. That setting is separate from **Safety Case and Transcript storage**, where you choose the bucket for readable cases. Timing matters on Claude Platform: you get Safety Case files only for messages sent after the workspace starts using its safety data bucket.